Two siblings are opening a second bakery and disagree about its phone line. Priya wants a brand-new number for the AI agent that will take calls. Her brother Arjun would prefer to reuse the internet-based line their first shop already pays for.

Either choice works with the ThunderPhone connector, which gives Claude access to a workspace on ThunderPhone, a voice AI platform for phone agents that answer and place real calls. From Claude, a user can search for phone numbers and provision them, meaning obtain a number and set it up for use. A user can also bring their own SIP/VoIP numbers, which are numbers that carry calls over the internet. Priya would take the first route by asking Claude to search for a number and provision it, and Arjun would take the second by bringing the shop's existing number.